Telling Claude that a tool result will arrive later is something a developer's application can do so that Claude proceeds to other work instead of pausing. Absent that signal, Claude holds off after each tool call until its result comes back. Anthropic provides this ability through async tools, introduced on December 9, 2026 for Claude Opus 4.8 and later models.